**When a prompt-blocking hook crashes in Claude Code**

A Claude Code mod that screens prompts doesn't block anything by failing. Should its event handler throw an error or time out before calling `next`, the function that hands the prompt onward, Claude Code skips that handler and the prompt is sent anyway. A check meant to return `{ drop: 'the reason' }` therefore has no effect when it breaks. For the prompt to be stopped in that situation as well, attach a `.catch` handler to the `prompt.submit` hook.